**`slack_workspace` targets and their reach**

A `slack_workspace` target attaches a Claude Tag Bundle, a named set of access such as connectors and repositories, to a workspace and also covers that workspace's channels. During an audit, resolve its `slws_` ID to the workspace together with all of its channels. A `slack_channel` target is narrower: its `slch_` ID maps to one channel. Both types come from the Claude Tag API, in beta for Claude Enterprise organizations only.